**Tool lists in slash command patterns**

A Claude Code slash command is a Markdown file of instructions for Claude, and its YAML frontmatter can include an `allowed-tools` field that lists tools for the command. The simple command examples in the command-development skill of Anthropic's plugin-dev plugin name seven key patterns: read-only analysis, git operations, single argument, multiple arguments, fast execution, file comparison and context gathering. Three of the seven set `allowed-tools`.

Read-only analysis lists `Read` and `Grep`, and its body tells Claude to analyze without modifying anything. The skill recommends it for code review, documentation and analysis.

```markdown
---
allowed-tools: Read, Grep
---

Analyze but don't modify...
```

The git operations pattern lists `Bash(git:*)`. Its body uses the bash execution syntax, an exclamation mark followed by a command in backticks, to embed the output of `git status`. Repository status and commit analysis are its stated uses.

```markdown
---
allowed-tools: Bash(git:*)
---

!`git status`
Analyze and suggest...
```

Context gathering lists both `Bash(git:*)` and `Read`. It places bash output and file references, written with the @ syntax, ahead of the instruction to analyze, and it is intended for informed decision making.

```markdown
---
allowed-tools: Bash(git:*), Read
---

Context: !`git status`
Files: @file1 @file2

Analyze...
```

The remaining four templates have no `allowed-tools` line. Two of them concern arguments, one sets a model and one compares a pair of files.